**Recipe: classify how a Managed Agents workflow run ended, in Python**

A workflow run in Claude Managed Agents (beta) is one execution of a program that an agent wrote to run many agents. The last of its `workflow_run.*` events, `workflow_run.status_ended`, includes a `result`. A failed run nests its error inside that result:

```json
{"type": "error", "error": {"type": "timeout_error", "message": "..."}}
```

This Python function takes the event as a parsed JSON dictionary and returns a label:

```python
import logging

KNOWN_ERRORS = {
    "timeout_error",
    "program_error",
    "thread_limit_error",
    "unknown_error",
}

def classify_end(event: dict) -> str:
    result = event["result"]
    kind = result["type"]
    if kind == "error":
        error = result["error"]
        logging.error("run %s: %s", event["workflow_run_id"], error["message"])
        if error["type"] in KNOWN_ERRORS:
            return f"error: {error['type']}"
        return "error"
    if kind in ("completed", "stopped"):
        return kind
    return "ended some other way"
```

The logging call writes `message` unchanged because that text is safe to log. The two fallbacks differ on purpose. An `error.type` outside the known set still counts as an error. A `result.type` that the function doesn't recognize means the run ended some other way, so it gets neither a success label nor an error label. The `completed` label says only that the workflow finished running, and work on its threads may still have failed.

Keep `session.error` events away from this function. The failing thread's stream gets one when something the session depends on fails, such as the model, an MCP server, credentials, or billing, and that event alone doesn't end a run. If the failure makes one of the run's threads fail, and the workflow lets that end the run, the function later receives a result with `program_error`.